Elena debugs front-end performance for a living, so when Claude Code's memory stays high she wants to track down the cause herself. She has run `/heapdump`, which wrote a `.heapsnapshot` file (a JavaScript heap snapshot) and printed a summary in the conversation.

Her path depends on what that summary says. If most memory is JS heap, she opens Chrome DevTools, goes to Memory → Load, and loads the `.heapsnapshot` file. Sorting by retained size shows what is holding the memory.

If the summary says most memory is native, the snapshot can't show it. In that case she includes the summary's leak indicators, such as a high memory growth rate or an unusually high number of open handles, in her report instead. Either way she doesn't share the `.heapsnapshot` file, since it includes names from her data.